`QuickStart.java` is the Claude API quickstart program for the Anthropic Java SDK. It uses a top-level `static void main()` as its entry point and is saved in the project's Java source directory, usually `src/main/java/`. The project needs JDK 25 or later plus Gradle or Maven on the `PATH`. The launch command depends on the build tool.

Gradle:

```bash
gradle run
```

Maven:

```bash
mvn compile exec:java -Dexec.mainClass=QuickStart
```